A freelance automation consultant is wiring a no-code workflow for a client who wants a weekly report of their Slack workspaces. The HTTP step has an authentication dropdown with several choices, and she is unsure how the client's key should be sent.

The workflow calls List Slack Workspaces, the beta Claude Tag method of the Claude API at `GET /v1/organizations/claude_tag/slack_workspaces`. Anthropic's example request passes the API key as a bearer token, meaning an `Authorization` header with the word `Bearer` followed by the key:

```bash
curl https://api.anthropic.com/v1/organizations/claude_tag/slack_workspaces \
    -H 'anthropic-version: 2026-10-21' \
    -H 'anthropic-beta: experimental-claude-tag-2026-10-21' \
    -H "Authorization: Bearer $ANTHROPIC_API_KEY"
```

She should pick the bearer option and paste in the key. If the call returns status 403, she can read `error.details.error_code` in the body, where codes such as `api_key_scope_missing` and `organization_level_scoped_api_key_required` appear.